Defenders came first when Anthropic decided who should get its code-scanning and patch-generating capabilities: the company says it put them in defenders' hands first. Anthropic also ties this work to its own safety research. The product in question is Claude Security, and the webinar "Claude Security: Putting Claude to Work for Defenders" is where Anthropic says it shares how the work links to that research and why defenders were the priority.